**Q: When an agent opens a file with the `read` tool in Managed Agents, where is the path resolved from? Can it be absolute?**

The path is relative to the runner's working directory. In Anthropic's beta Managed Agents API, the `read` tool of the `agent_toolset_20260401` toolset reads the contents of the file named in `file_path`, a string:

```json
{"file_path": "notes.txt"}
```

An absolute path works only when the runner permits it, so whether one is accepted depends on the runner. The payload type is `BetaManagedAgentsAgentToolset20260401ReadInput`. Besides `file_path`, it has one optional field, `view_range`, for reading a range of lines.